An employee at an architecture practice asks the office administrator who turned down his connector request. The administrator did not do it herself, and neither of her two colleagues remembers doing it.

For a Claude Enterprise organization, the place to look is the `resolved_by` field returned by List Connector Request Requesters, an endpoint of the beta Connectors API. It names whoever decided the request, in one of two forms. A `BetaConnectorUserActor` is a member of the organization, shown by identity only: user ID, name and email address. A `BetaConnectorAPIActor` is the Admin API key that acted, identified by its ID, so the decider she finds may be a key rather than a named person.

The field can also be null, in the same cases as `resolved_by` on a Connector Request. The call requires `anthropic-beta: ce-connectors-2026-09-16` and is unavailable where HIPAA readiness is enabled.